Export memory is the Claude setting that downloads a person's memory as a .zip of Markdown files. It is used by going to Settings > Your Claude on the web or Claude Desktop and selecting "Export" next to it. The option doesn't appear if memory is off or if data export is blocked. On Team and Enterprise plans, users see it only when "Allow members to export their own data" is on for their organization, and owners don't see it.